An administrator who has configured a customer KMS key for a Claude API organization may want proof that the key functions, not just that a config for it exists. That proof comes from having Anthropic exercise the key directly against the customer's KMS. The call that does this is Validate External Key, part of the beta organization API, and it answers with `success` or `failure`.